# Comparison: three Entra token setups in the Claude Office add-in

Setting `entra_sso=1` in a manifest built by the claude-for-msft-365-install plugin makes the Claude Office add-in acquire an Entra ID token at startup. Bedrock uses it as the STS web identity, the bootstrap endpoint (a service the organization hosts for dynamic config) takes it as Bearer auth, and per-user attributes ride inside it as `extn.*` claims. Admin consent comes first; otherwise every user meets a Microsoft consent dialog on first open. Setups that need no Entra, such as static gateway config or Vertex with Google OAuth, leave the key off.

Two further keys change what the token is. The `aud` claim names its audience and `scp` names its granted scope.

| Keys added to `entra_sso=1` | Token sent | `aud` | `scp` |
|---|---|---|---|
| none | ID token | GUID of Anthropic's multi-tenant app | absent |
| `graph_client_id=<your-app-guid>` | ID token | GUID of the app in the customer's tenant | absent |
| also `entra_scope=api://<your-app-guid>/<scope>` | access token | the API's App ID URI | the granted scope |

The second row suits an endpoint that requires `aud` to match an app in its own tenant. The plugin's consent command covers only Anthropic's default app. The third row suits an OAuth2 protected resource that validates both `aud` and `scp`, or an RFC 8693 token-exchange service. A scope of `/.default`, which requests all consented scopes, also works.

`entra_scope` requires `graph_client_id`, and the build script enforces the pairing. It accepts any non-blank scope string, so a malformed one appears as an `AADSTS` error at sign-in. Both keys are manifest-only: the add-in needs them to initialize NAA for sign-in before it can read extension attributes or call the bootstrap endpoint.